Building a login form with an AI coding agent tends to go better in rounds than in a single, fully specified request. The developer first asks for the minimum with "Create a basic user login form," next says "add input validation," and afterward requests "implement password strength requirements." Anthropic presents this sequence as an example of starting simple and refining iteratively in its article "How to scale agentic coding across your engineering organization."